**Q: How can an organization gauge how far along it is at modernizing legacy systems?**

Anthropic's Code Modernization Playbook presents a modernization maturity model for this purpose. It says organizations typically progress through four distinct levels of maturity, each building on the previous one and adding capabilities for more sophisticated approaches. Understanding the levels helps an organization assess its current state and chart a path toward more effective modernization practices. In the playbook's example model, the four levels are named Ad hoc, Planned, Systematic and Optimized, in that order.